`extraEnv` appears twice in the forward proxy values of the Helm chart for a Claude Enterprise MCP tunnel, once under `setup` and once under `tunnel.client`. Each holds the `HTTPS_PROXY` address. The pod spec and the Helm history both store that address, so it must not contain credentials. If the forward proxy demands them, a rule that lets the stack through without credentials is the preferred route.

```yaml
setup:
  extraEnv:
    - {name: HTTPS_PROXY, value: "http://proxy.example.corp:3128"}
tunnel:
  client:
    extraEnv:
      - {name: HTTPS_PROXY, value: "http://proxy.example.corp:3128"}
```